The page titled "Model IDs and versioning" sits at https://platform.claude.com/docs/en/about-claude/models/model-ids-and-versions in the Claude Platform documentation. Three topics make up its subject: model IDs, aliases and pinned snapshots, and how each of them works. A model ID is the identifier of a model on a given platform; for Claude Sonnet 5.5 on the Claude API, it is `claude-sonnet-5-5`.